**Naming both output formats in a Claude Cowork prompt**

Naming both output formats is a prompt practice for competitive comparisons in Claude Cowork. The prompt says: "Output a PowerPoint deck for sales and an Excel workbook with the feature-by-feature matrix." Each file has its own job. The PowerPoint deck is what the sales team presents. The Excel matrix is what they filter when a prospect asks about one specific feature, so the request states both explicitly.